Rafael's research app called a literature-search tool on an MCP server and got back an ID and the word `working` instead of any papers. He wonders how to collect the actual answer.

What he received is a `CreateTaskResult` from the Model Context Protocol (MCP) Tasks Extension, defined in proposal SEP-2663 (created 2026-04-27, status Final). It is a handle for work that the server is doing asynchronously. Once a client has it, the client begins polling with the `tasks/get` method, passing the task's ID:

```json
{
  "jsonrpc": "2.0",
  "id": 3,
  "method": "tasks/get",
  "params": {
    "taskId": "786512e2-9e0d-44bd-8f29-789f320fe840"
  }
}
```

On each poll while the task has the `"working"` status, the server returns a regular task response showing the `taskId`, `status`, timestamps, `ttlMs` and `pollIntervalMs`. Rafael keeps polling until the status changes. Because SEP-2663 is a historical record of the accepted design, the current MCP specification holds the authoritative requirements.